**Q: Why is the law-student plugin's bar-prep-questions skill so cautious? It's only writing practice questions.**

Because a practice question is also a statement of law. The bar-prep-questions skill, in the law-student plugin of Anthropic's claude-for-legal repository, grounds what it calls its confidence discipline in two sentences: "Every question generated states a rule. A wrong rule stated confidently is worse than no question."

The skill's other instructions on confidence follow from that principle. Claude is told to write a question normally when the rule is black-letter, to flag it inline when the rule is uncertain, and to produce no question at all when it has no reliable rule for the area.